**Weird one: we attached our own encryption key to a workspace and now I can't use History or Share in the Playground. Did something break?**

Nothing broke. That is how the Playground in the Claude Console behaves in a workspace that uses a customer-managed encryption key (CMEK) on Claude Platform. Both **History** and **Share** are turned off in that workspace. New prompts and responses also aren't saved in the browser, so don't rely on the Playground to hold onto your work there. If you develop a prompt that you want to keep, copy it somewhere of your own.